Citations from claude-for-legal's employment-legal plugin are all flagged as unverified unless a research tool is connected, in which case they get checked against a current database. Claude Code users grant authorization at the point a skill asks, while Cowork users go to Settings → Connectors. The recommendation to set this up ahead of the first review comes at the close of the plugin's `cold-start-interview` setup skill.